**Claude models with the latest knowledge cutoff**

*My app answers questions about libraries that changed in late summer 2026. Among Fable 5.2, Opus 5.6, Sonnet 5.6 and Haiku 5.5, whose knowledge reaches that far?*

Look at Claude Opus 5.6 and Claude Sonnet 5.6, which both have a reliable knowledge cutoff of October 2026. That term means the date through which a model's knowledge is most extensive and reliable.

Claude Fable 5.2 and Claude Haiku 5.5 have an earlier reliable knowledge cutoff, June 2026. Changes from August or September 2026 fall after that date but before the October 2026 cutoff of the other pair. A higher price does not mean a later cutoff here: Fable 5.2 is the most expensive of the four and sits in the June group.